The risk tier assessment for enterprise Agent Skills evaluates each Skill against seven risk indicators before deployment is approved. Five carry a High concern level: code execution, instruction manipulation, MCP server references, network access patterns and hardcoded credentials. The remaining two carry a Medium concern level: filesystem access scope and tool calls. Each indicator pairs something to look for in the Skill with a rating of how serious the finding is.